Before a construction firm's bid-estimating assistant gets any new safety tooling, the legal team wants two answers from the developer: is the offering generally released, and which contract governs it? The firm calls Claude through Claude Platform on AWS.

The offering in question is Enterprise Frontier Safeguards (EFS), and on Claude Platform on AWS it is in beta. The developer should record that status in the request to legal. As for the contract, EFS is available under the firm's own agreement with Anthropic. Examples of such terms are the Internal use only terms, the Commercial Terms of Service at https://www.anthropic.com/legal/commercial-terms, and the Service Specific Terms at https://www.anthropic.com/legal/service-specific-terms. Those are the documents to hand to the lawyers, along with whatever agreement the firm has already signed with Anthropic.